The cross-surface rule for custom Agent Skills (packages of instructions and optional resources that you write for Claude) is that nothing syncs. A Skill added in claude.ai reaches the Claude API only through a second, separate upload there. The reverse is also true: a Skill uploaded through the API is unavailable in claude.ai. Claude Code reads its Skills from the filesystem and stands apart from both. Every surface where you want a Skill needs its own upload and its own management.